**`pause_turn` in a programmatic tool calling loop**

`pause_turn` is the `stop_reason` value that keeps the Python tool loop going in the November 2026 Claude API latency cookbook. For programmatic tool calling, where a model-written script calls your tools, the loop appends each assistant reply to the history and sends tool results whenever the reply has `tool_use` blocks. With no tool calls, it continues on `"pause_turn"` and otherwise stops. `timed_stream` is the cookbook's request helper, and `list_paid_claims` is the tool.

```python
while len(secs) < 40:
    m, marks = timed_stream(**request, messages=history, **extra)
    secs.append(marks["done"])
    history.append({"role": "assistant", "content": m.content})
    if m.container:
        extra["container"] = m.container.id
    results = [
        {"type": "tool_result", "tool_use_id": b.id, "content": list_paid_claims(**b.input)}
        for b in m.content
        if b.type == "tool_use"
    ]
    if results:
        history.append({"role": "user", "content": results})
    elif m.stop_reason != "pause_turn":
        break
```